# Reference card: four federation IDs and the places they appear

Workload Identity Federation (WIF) exchanges a workload's signed identity token for a Claude API access token. On AWS, the same four identifiers accompany the token in a raw HTTP exchange, in the Anthropic Python SDK and in an EKS pod's environment.

| Identifier | Shape | JSON field and Python argument | Environment variable |
|---|---|---|---|
| Federation rule | `fdrl_...` | `federation_rule_id` | `ANTHROPIC_FEDERATION_RULE_ID` |
| Organization | UUID | `organization_id` | `ANTHROPIC_ORGANIZATION_ID` |
| Service account | `svac_...` | `service_account_id` | `ANTHROPIC_SERVICE_ACCOUNT_ID` |
| Workspace | `wrkspc_...` | `workspace_id` | `ANTHROPIC_WORKSPACE_ID` |

**Raw HTTP.** POST a body with `content-type: application/json` to `https://api.anthropic.com/v1/oauth/token`. Besides the four IDs, it holds `grant_type` with the value `urn:ietf:params:oauth:grant-type:jwt-bearer` and `assertion` with the JWT. Success yields an `access_token` prefixed `sk-ant-oat01-` and `expires_in`, counted in seconds.

**Python on the AWS STS path.** The IDs go to `WorkloadIdentityCredentials`. Here `get_sts_web_identity_token` is your function that calls STS `GetWebIdentityToken` and returns the token.

```python
import os

import anthropic
from anthropic import WorkloadIdentityCredentials

client = anthropic.Anthropic(
    credentials=WorkloadIdentityCredentials(
        identity_token_provider=get_sts_web_identity_token,
        federation_rule_id=os.environ["ANTHROPIC_FEDERATION_RULE_ID"],
        organization_id=os.environ["ANTHROPIC_ORGANIZATION_ID"],
        service_account_id=os.environ["ANTHROPIC_SERVICE_ACCOUNT_ID"],
        workspace_id=os.environ.get("ANTHROPIC_WORKSPACE_ID"),
    ),
)

message = client.messages.create(
    model="claude-opus-5-6",
    max_tokens=1024,
    messages=[{"role": "user", "content": "Hello from AWS"}],
)
```

**EKS pod on the projected-token path.** The pod sets the four variables from the table and a fifth, `ANTHROPIC_IDENTITY_TOKEN_FILE`, which gives the path of the Kubernetes-projected token. When the federation rule spans multiple workspaces, `ANTHROPIC_WORKSPACE_ID` is required.